**Thinking retention by model generation (Claude API)**

Thinking retention, meaning that earlier turns' thinking blocks stay in context, is the default on Claude Haiku 5.5, Sonnet 4.6 and later, and Opus 4.5 and later, including Claude Opus 5.6. On these models, a request with thinking enabled that adds a plain user message (one that is not a tool result) leaves the messages tier of the prompt cache valid. Earlier Opus and Sonnet models, and Haiku models through Haiku 4.5, respond to the same request by stripping the previously cached thinking blocks. Each message after the first stripped block then falls out of the cache.